**Can a colleague in another organization resume my conversation, thinking blocks included? We use the Claude Agent SDK.**

That may fail: in the Claude Agent SDK and in Claude Code, a conversation that comes from another organization can get a 403 error. Apart from that case, moving a conversation to a different account or cloud platform works like a model switch under preserved thinking. You keep sending the full history, thinking blocks and all. Some reasoning may not carry over. Blocks from certain models, Claude Opus 5.6 and Claude Sonnet 5.5 among them, work only in the account that produced them or a linked one. Elsewhere the API drops them unbilled, and the drop doesn't fail the request.